**Starting a new custom-tool agent on the Claude Messages API. Tool runner or my own loop: is there a quick rule for deciding?**

Default to the SDK tool runner (beta), which calls the API, executes your tool functions and feeds results back until Claude stops calling tools. Switch to a manual agentic loop if you need human-in-the-loop approval, custom logging or conditional execution.

Two needs that sound like they require a manual loop don't. Error interception (inspecting a tool result before Claude gets it, with `generate_tool_call_response()` / `generateToolResponse()`) and result modification (changing the result before it goes back) are both covered by the runner. Separately, async tools always need the manual loop, and Rust has no tool runner at all.